**How do I tell Glean which search results were any good?**

Call `POST /rest/api/v1/feedback`. This Glean Client API endpoint reports user or agent actions on search results so that the ranker can learn. The enterprise-search skill in Anthropic's claude-tag-plugins repository documents two request fields, and both are required. `event` is a string naming the action, such as `UPVOTE`, `DOWNVOTE`, `CLICK`, `VIEW`, `DISMISS` or `SEEN`. `trackingTokens` is an array of per-result tokens, which come from the `trackingToken` field on each result of a search, so keep those tokens when you search. A request body looks like this:

```json
{"event": "UPVOTE", "trackingTokens": ["token-from-search-result"]}
```